Before a workshop, an instructor named Fatima is writing the list of things attendees must install on their laptops to follow the Vercel self-hosted sandbox demo in Anthropic's claude-quickstarts repository. The demo runs managed-agent sessions in Vercel Sandboxes, started by a webhook.

Each attendee needs Node 20+ and the Vercel CLI, which installs with:

```sh
npm i -g vercel
```

They also need the `ant` CLI, version 2.0 or later, which creates the environment and agent with `ant apply .` and starts test sessions with `ant beta:sessions create`. The `jq` tool is required as well, since the setup and test steps use it to pull resource IDs out of `claude-lock.json`. For authentication, each person runs `ant auth login` once, or exports `ANTHROPIC_API_KEY` in their shell instead. Either one is enough, so Fatima lists both as alternatives.